**Q: Is the Claude Tag Skills view a live feed? I ran a skill in Slack a few minutes ago and want to show a colleague the updated count. Also, will they even be able to open it?**

It isn't live. The Skills view in Claude Tag analytics, announced in beta on October 26, 2026, refreshes once a day, so a skill Claude ran a few minutes ago may not be reflected until the next daily refresh. As for access, anyone who can view your organization's Analytics dashboard can open the Skills view. If your colleague already has that dashboard access, they can look at it themselves.